The `/cold-start-interview` skill in Anthropic's claude-for-legal litigation-legal plugin tells Claude to re-read every captured answer in order before committing the plugin config. The pass looks for three kinds of mistake. For contradictions between answers, such as "fight everything" against "settle quickly," Claude surfaces both and asks which governs. For drifted specifics, meaning names, dates or thresholds that changed along the way, it confirms the final value. For skipped gaps, it names blanks that the user might want to complete now rather than via `--redo`.